A beta header is the value that enables a particular beta feature of the Claude API. In the Anthropic Python SDK, you add it to the `betas` field, a list, when creating a message with `client.beta.messages.create()`. Context editing is one such beta feature, and its header is `context-management-2025-06-27`.

```python
from anthropic import Anthropic

client = Anthropic()

response = client.beta.messages.create(
    model="claude-opus-5-6",
    max_tokens=1024,
    messages=[{"role": "user", "content": "Draft a short greeting."}],
    betas=["context-management-2025-06-27"],
)
```